In a stage-lighting app, Claude reads existing cue sheets and writes new ones, and the developer guesses which action happened by scanning Claude's chat reply. The code execution tool's text editor sub-tool, `text_editor_code_execution`, labels each result by type instead. Viewing a file returns `text_editor_code_execution_view_result` with five fields: `file_type`, `content`, `num_lines`, `start_line` and `total_lines`. Creating a file returns `text_editor_code_execution_create_result`, which has the field `is_file_update`, telling whether the file already existed.

```json
{
  "type": "text_editor_code_execution_create_result",
  "is_file_update": false
}
```

Here `false` means the cue sheet is new. Both result types arrive as the `content` of a `text_editor_code_execution_tool_result` block, so the app switches on the inner `type` value and reads only the fields belonging to it.